**The auto-mode classifier in Claude Code 2.1.218**

The auto-mode classifier, which decides on actions when Claude Code runs in auto mode, took over several decisions in version 2.1.218. It adjudicates the dangerous-rm check, the background-`&` check and the suspicious-Windows-path check, none of which opens a permission dialog in auto mode any longer. In plan mode with auto, it also judges Bash commands that the static analyzer can't prove read-only, which previously caused a prompt.